**One open pull request per branch for a Claude Code watch**

For Claude to see checks and comments while it works on your change on GitLab, Bitbucket, or Azure DevOps, the branch must have one open merge request or pull request, and only one. The account of your saved token has to be the one that opened it, and it can't come from a fork. With several open, close the extras; with none, create one into the branch named in the message. When yours goes into some other branch, enter `/ship stop` followed by `/steward origin/<branch>`. Claude Code's `/ship` and `/steward` flag this problem with the words `Claude Code found no open`.